Tasks t18 and t19 of the support-desk eval in anthropics/single-agent-loop-kit cover two gaps found during the as-tool example run of 2026-10-09. At the check-in after the baseline, the session found no task where the serial number arrives on a second turn and none for a serial number that does not exist. The person went ahead without them. According to the run's README, neither task has been run on a real model.